Some matched operations should never execute, and others only need a message before they go ahead. The first case calls for `action: block`, which prevents execution, and the second for `action: warn`, which shows the message and allows the operation.

```markdown
---
name: block-chmod-777
enabled: true
event: bash
pattern: chmod\s+777
action: block
---
```

Either setting is written in the frontmatter of a rule file for the hookify plugin.